A salesperson who needs to research an account, prepare for a call, see where their pipeline stands, or make an update in Salesforce can do each of these from Claude. The claude.com changelog describes these tasks as what a user can do with the Salesforce in Claude plugin, which is generally available on Claude Team and Enterprise plans.